The amendment-history skill, which traces contract changes in Anthropic's claude-for-legal commercial-legal plugin, tells Claude to end with the next-steps decision tree defined under `## Outputs` in the plugin's CLAUDE.md. The options are to be customized to what the skill just produced. Five default branches exist: draft the X, escalate, get more facts, watch and wait, and something else. The skill calls them "a starting point, not a lock-in," and leaves the choice among the options to the lawyer.